**Turning a Python function into an MCP prompt**

To offer clients a reusable, pre-written instruction from a Python MCP server, a developer writes a function whose return value is the list of messages making up the whole prompt. That function also needs a name and a description attached to it. Both are supplied as the `name` and `description` arguments of the decorator placed above the function, `@mcp.prompt()`:

```python
@mcp.prompt(
    name="format",
    description="Rewrites the contents of the document in Markdown format."
)
```